**A memory override field that repeats the tool name**

An override for a memory tool on a Managed Agents agent on Amazon Bedrock can state its tool twice, provided the two values match. The required `name` carries one of seven tool values, such as "memory_read" or "memory_str_replace". A second string draws on the same seven, may be left out, and has to be identical to `name` when present. In the Anthropic Terraform provider's `anthropic_beta_bedrock_agent` resource, under `tools.memory_toolset_20261030.configs`, that field is `type`.

```terraform
configs = [{
  name    = "memory_str_replace"
  type    = "memory_str_replace"
  enabled = false
}]
```